**Q: I spotted a Convex listing in the Claude marketplace. What does adding it actually get me?**

The Convex connector, listed in the Claude marketplace on claude.com, connects Claude to official Convex guidance for building full-stack JavaScript and TypeScript applications. Once you add it, you can get three kinds of help directly in Claude: setup instructions for Convex, guidance on integrating it, and advice on scaling. That help comes through four tools, which cover starting a new Convex app, adding Convex to a project you already have, scaling, and reading the Convex runbook. Each tool returns instructions and reference material. None of them executes commands or changes your project.